Removing an environment with AWS credentials means signing the DELETE request: curl's `--aws-sigv4` flag names the region and the `aws-external-anthropic` service, while `--user` carries the access key ID and secret. The session token goes in `x-amz-security-token`, and the workspace goes in `anthropic-workspace-id`.

```bash
curl https://aws-external-anthropic.$AWS_REGION.api.aws/v1/environments/$ENVIRONMENT_ID \
    -X DELETE \
    --aws-sigv4 "aws:amz:$AWS_REGION:aws-external-anthropic" \
    --user "$AWS_ACCESS_KEY_ID:$AWS_SECRET_ACCESS_KEY" \
    -H "x-amz-security-token: $AWS_SESSION_TOKEN" \
    -H "anthropic-workspace-id: $ANTHROPIC_AWS_WORKSPACE_ID" \
    -H 'anthropic-version: 2026-10-21' \
    -H 'anthropic-beta: managed-agents-2026-04-01'
```

This is how Delete Environment (beta) is called on Claude Platform on AWS.